Dmitri, an IT administrator at a regional furniture distributor, keeps getting the same question from colleagues: how do they get Claude to do a whole job with the files on their computers? He has been walking people through it one desk at a time and wants something short that he can send instead.

Claude Academy has a video tutorial for this, titled "Delegating your first task in Claude Cowork". It runs 4 minutes. Claude Cowork lets a person hand off complete tasks to Claude, which works directly with their files, connected tools and browser. The video walks through setting up folder access and connectors, delegating a first task, and reviewing Claude's plan before it makes changes on the machine. Dmitri can share the address with his colleagues: https://academy.claude.com/tutorials/delegating-your-first-task-in-claude-cowork